Camille, a consultant advising a pet-supplies subscription company, has already noted the study, automation and conversation tools of an interview connector for Claude. She is finishing her inventory and wants to know what else is on the list.

The Perspective AI connector, which lets Claude design and field AI-moderated customer interviews, has seven more tools in its Claude marketplace listing, beyond those prefixed `perspective_`, `automation_` and `conversations_`:

```
agent_template_get
agent_template_search
campaign_get
integration_manage
onboarding_start
participant_invite
participant_search
```

Two begin with `participant_` and two with `agent_template_`, while `campaign_get`, `integration_manage` and `onboarding_start` each stand alone. On participants, the listing says that a study can be shared with invited participants and that Claude can create invite links for them. Using the connector requires a Perspective AI account and an OAuth sign-in.